At a company selling a coding assistant, a developer points an internal release-notes script at the Google Cloud project that serves enterprise customers. Its Claude requests get refused, while customer traffic goes through fine.

That project has Enterprise Frontier Safeguards (EFS) turned on, the beta feature on Claude Models on Google Cloud (Google managed) that stores retained data in the company's bucket. On the models that EFS covers, an EFS project refuses any request lacking an active user profile. A profile represents one end customer, and its ID travels in the `anthropic-user-profile-id` header. The internal script names no profile, so its requests are refused.

The fix is to move the script to another project. The company's own traffic belongs in projects other than the EFS one, and so does traffic for end customers without EFS.